A bike shop owner has one square image and a small budget. He figures he can stretch the same picture to fill every placement and skip making a second version.

The ad-manager skill in Anthropic's Small Business plugin advises against that and tells Claude to generate at least two sizes: the square, 1080 x 1080 for feeds, and the vertical, 1080 x 1920 for Stories, Reels and TikTok. The skill gives two reasons. According to it, vertical placements are where most of the cheap impressions live, which matters to an owner watching costs. It also says a square image stretched into a vertical slot looks like a mistake. For the bike shop, that means a proper vertical version alongside the square is the minimum set.